# Questions and answers on strict tool use and its limits

**What does a strict tool definition look like?**
On the Claude API, strict tool use makes tool inputs follow a JSON Schema. In the Python SDK, you pass a definition like this one in the `tools` list of `client.messages.create`, together with `model="claude-opus-5-6"`, `max_tokens=1024` and your `messages`:

```python
tools = [
    {
        "name": "search_flights",
        "strict": True,
        "input_schema": {
            "type": "object",
            "properties": {
                "destination": {"type": "string"},
                "departure_date": {"type": "string", "format": "date"},
                "passengers": {
                    "type": "integer",
                    "enum": [1, 2, 3, 4, 5, 6, 7, 8, 9, 10],
                },
            },
            "required": ["destination", "departure_date"],
            "additionalProperties": False,
        },
    }
]
```

**When is the input guaranteed to match?**
The guarantee holds when the stop reason is `tool_use`. A `passengers` value is then an integer from 1 to 10, not `"2"` or `"two"`.

**Will a strict server tool run on a call that misses its schema?**
It won't, because a matching call is the condition for running. Code execution is the one exception.

**What do Inference hooks change?**
If they govern the request, a mismatched call can end the response with `schema_enforcement_failed`, with server tools or MCP tools left unrun. Discard that response.

**How do I recognize an unfinished call in a stream?**
Look for a `tool_use` block that stayed open. Its input stops short, `content_block_stop` never arrives for it, and no other block comes afterward.

**What should I do with that block?**
Drop it. The stream will have ended on `schema_enforcement_failed`, an early stop such as `max_tokens`, or an `error` event. The block shouldn't be executed, and it shouldn't be included in your next request.